**Approval before sandbox-affecting settings apply in Claude Code**

Weakening sandbox isolation, injecting credentials, sending sandbox traffic through your own proxy, and terminating sandbox TLS all stopped taking effect without approval in Claude Code 2.1.251 (August 28, 2026) when they came from server-managed settings. Reviewing such changes became shorter as well. Only what differed from the last approval was shown, an improvement made to the managed settings approval dialog.